**Q: I heard the Claude Code VS Code extension lets you push a long-running command out of the way and carry on. True? And did anything change for Chrome?**

True. In VS Code, Claude Code 2.1.287 added "Run in background" to a running command or sub-agent. It moves that work to the background so you can keep working.

The Chrome side changed in the same release. The Claude in Chrome "Enabled by default" switch now also connects the editor's own sessions. Those sessions still ask before browser actions, so turning the switch on connects them without removing that check.